**Limits on identifying an individual's information in Anthropic's training data**

A privacy rights request relating to Anthropic's training data runs into a practical limit: Anthropic's ability to identify the information that relates to one specific individual is restricted. The causes lie in how the data is handled and how models such as Claude work. Personal data collected incidentally is not linked to a particular person, models do not store text like a database, and trained models neither access nor pull from the original training data.